**The two error channels in tres-report-create**

The `tres-report-create` skill of the TRES Finance plugin for Claude Code describes two ways a report can fail. In the first, the trigger returns HTTP 400 with the problem under `error` / `error_type`, while the GraphQL `errors` field is empty or absent. In the second, the trigger returns 200 and the report later ends with `status: ERROR`. Claude is told to treat any non-empty `error` as a hard failure and never to assume success from a 200 alone.